Memory entries in Claude outlast the conversations that produced them. Deleting a chat, whether yourself or through a retention period, leaves the memory generated from it in place. To remove such an entry, delete the individual memory, which is possible while memory is on. Two related points cover data handling: your saved memory is part of data exports, and Enterprise data retention policies apply to chat search and to incognito chats.